Following a colleague's tip, Owen, a QA engineer testing a shipping-rates integration built on the Model Context Protocol (MCP), set up Claude Desktop for inspection. He created `developer_settings.json` with `allowDevTools` set to true, but then could not remember how to bring up the inspection panels, and his colleague had mentioned something odd about a second window.

That setting enables Chrome DevTools, the browser's developer tools, inside Claude Desktop, and a keyboard shortcut opens them. On macOS the shortcut is `Command-Option-I`. On Windows it is `Ctrl+Alt+I`. When Owen presses it, two DevTools windows appear, which is the expected result and not a glitch. One belongs to the main content window, and the other belongs to the app title bar window. From there he can use the Console panel to inspect client-side errors and the Network panel for message payloads and connection timing.